**Q: My Claude Security scan in Claude Code stopped halfway. Is there a way to pick it back up instead of starting over?**

Yes. The Claude Security plugin for Claude Code, in the anthropics/claude-plugins-official repository, has a job recipe for this in its claude-security skill. The recipe is `continue-scan.md`, a set of instructions that Claude follows, and you invoke it by typing:

```
/claude-security continue the scan
```

The recipe tells Claude to ask no question and to make no new report directory. It also tells Claude to write a report only where the recipe itself says so. If the call that resumes the scan fails or is stopped in turn, that counts as a new stop.